**An AWS-signed Claude request that names a Workspace**

AWS credentials plus a Workspace ID are the inputs for this way of calling the Claude Messages API with curl. The options below cover AWS SigV4 signing, the key pair, the session token, the Workspace header, the content type and the API version:

```bash
--aws-sigv4 "aws:amz:$AWS_REGION:aws-external-anthropic"
--user "$AWS_ACCESS_KEY_ID:$AWS_SECRET_ACCESS_KEY"
-H "x-amz-security-token: $AWS_SESSION_TOKEN"
-H "anthropic-workspace-id: $ANTHROPIC_AWS_WORKSPACE_ID"
-H 'Content-Type: application/json'
-H 'anthropic-version: 2026-10-21'
```

The JSON body is posted to `https://aws-external-anthropic.$AWS_REGION.api.aws/v1/messages`. That host and the signing name `aws-external-anthropic` belong to Claude Platform on AWS.